Teams that want pull requests reviewed, issues triaged, or maintenance run on a schedule from within their continuous integration (CI) pipeline can have Claude run in that pipeline. Claude Code's integration for this is GitHub Actions. For CI-driven automation on GitLab, the equivalent Claude Code integration is GitLab CI/CD, which works the same way on that platform.